For Claude apps gateway to forward model requests to Google Cloud's Agent Platform, two things must be true: the project has the Claude models enabled in Model Garden, and the gateway runs with an identity that may call the platform. In the Google Cloud example that identity is a dedicated service account named `claude-gateway`. How the container obtains it depends on the compute platform, with Workload Identity providing the binding on GKE and direct attachment doing so on Cloud Run. The permission itself comes from `roles/aiplatform.user`.